Suppose an export job asks the Claude Compliance API for the cloud-run (remote) sessions of three projects, and one of the three values it sends is not a valid project ID. The call to `GET /v1/compliance/apps/sessions/remote` fails with a 400 whose `error.type` is `invalid_request_error`:

```text
project_ids[] holds a value that is not a valid project id.
```

This is the endpoint's response pattern whenever it cannot apply the array parameter `project_ids[]`; a bad value is only one of several causes. Retrying the unchanged request is not the remedy, so the job needs the value fixed first.